# Inference hooks vocabulary: six terms for a new engineer

**Inference hooks.** A feature offered only to Claude Enterprise organizations. It sends selected content to an outside server and holds that content until the server rules on it. An Owner or Primary owner configures it in claude.ai, because only those roles hold the `organization:manage` permission. The Admin role lacks it.

**AI security server.** The HTTPS service that the organization picks to make the rulings. It needs an `https://` URL on port 443, on a publicly routable host, reachable without redirects. Reverse-tunnel hosts such as ngrok are blocked by Anthropic's network policy.

**Verdict round trip.** The exchange at the center of the feature. Checked content travels out to the AI security server, and an allow or deny answer travels back before Claude processes that content. In Shadow mode the exchange still happens, but a deny blocks nothing.

**Integration.** The engineering work on the organization's side. To develop an Inference hooks integration is to build the AI security server that gets called for verdicts.

**Request schema and verdict schema.** The pair of formats that Inference hooks define. The request schema describes what arrives at the AI security server. The verdict schema describes what the server returns. A server reads the first and writes the second.

**File checks (beta).** An extension that brings uploaded files under inspection. By default, Inference hooks check prompts and tool calls; file checks add files to that coverage and are still in beta. A failed file check counts toward the same circuit breaker as a failed prompt or tool call check. That breaker trips after sustained failures attributable to the server, and a trip stops checks of every kind.